The numbers don't match in a car-sharing company's helpdesk report: its tool sent nine requests to log members out of Claude, and the audit log export that an owner downloaded in claude.ai shows eight. One request may have stopped partway.

For the Claude Enterprise Admin API's sign-out request (in beta), the audit log holds only sign-outs that complete, under the event `org_user_trusted_devices_revoked`. An interrupted request isn't written there. If the organization has the Compliance API, the Activity Feed does show it, with `completed` set to `false`, so the developer can look there for the ninth attempt.

The remedy is to send the request again, which is safe to retry. After a 503, for example, whatever the request already ended stays ended, and a second request ends the rest. Once a request completes, it is recorded in the audit log.